**Piping MCP Inspector CLI output into `jq`**

A shell pipeline or CI step that parses results needs stdout to contain only JSON. By default the MCP Inspector CLI produces pretty-printed output intended for people, which is the `text` format. To get one JSON object on stdout, free of banners, a script passes `--format json`. This example spawns a stdio server with `node build/index.js` and prints the name of each tool it offers:

```bash
mcp-inspector --cli node build/index.js --method tools/list --format json | jq '.result.tools[].name'
```